**Some sites bury invisible text aimed at AI agents. How do I keep it out of what Claude reads?**

With Claude's browser use tool, your code decides what a page read contains. Build reads from what the page renders, either the accessibility tree or the visible text, instead of raw DOM source, so hidden text doesn't reach Claude.

Body text isn't the only thing a page controls. The `browser_state` block, where you report tabs and downloads in a tool result, also carries page-supplied values: tab titles, tab URLs, and each download's `url`, `path`, and `error`. Treat all of them as untrusted input, like everything else a page supplies.